Making words bold, italic, struck through, raised, lowered or set in small caps in a generated Word document takes a boolean option each: `bold: true`, `italics: true`, `strike: true`, `superScript: true`, `subScript: true` and `smallCaps: true`. Other effects take values, such as `highlight: "yellow"`, `color`, `size`, `font`, or an underline object with a type and a color.

```javascript
new TextRun({ text: "Underlined", underline: { type: UnderlineType.DOUBLE, color: "FF0000" } })
```

All of these are options of `TextRun` in the `docx` JavaScript library, as taught by docx-js.md in Anthropic's Resume Generator demo.